**Verifying Zoom webhook signatures in the Zoom plugin's REST API skill**

Anthropic's knowledge-work-plugins repository on GitHub includes a partner-built Zoom plugin, a Claude plugin for planning, building and debugging Zoom integrations. The authentication guide in its REST API skill addresses webhooks, the HTTP requests that deliver Zoom events to an application. Its advice for webhook security is to verify the signature on each request before doing anything with the event.

A signature here is an HMAC, a hash computed over a message with a secret key. The guide's pattern recomputes that hash and compares it with the value the request carries. The message has three parts joined by colons: the literal prefix `v0`, the value of the `x-zm-request-timestamp` header, and the request body serialized with `JSON.stringify(req.body)`. That string is hashed with HMAC-SHA256 using the webhook secret, the result is rendered as hex, and `v0=` is placed in front of it. The outcome is the expected signature.

Two headers therefore do different jobs. One, `x-zm-request-timestamp`, supplies input to the signed message. The other, `x-zm-signature`, holds the value to be checked, and the request counts as valid only when it equals the expected `v0=<hex digest>` string.

The guide's Node.js version relies on the `crypto` module and wraps the check in a function that returns whether the two values match:

```javascript
const crypto = require('crypto');

function verifyWebhook(req, secret) {
  const message = `v0:${req.headers['x-zm-request-timestamp']}:${JSON.stringify(req.body)}`;
  const signature = crypto
    .createHmac('sha256', secret)
    .update(message)
    .digest('hex');
  
  const expected = `v0=${signature}`;
  return req.headers['x-zm-signature'] === expected;
}
```

The prefix appears in two forms: `v0:` with a colon opens the message, while `v0=` with an equals sign opens the signature.